Admin API support on Claude Models on Google Cloud (Anthropic managed) is narrow. Most of its organization-management endpoints aren't offered, and Admin API keys don't work. Workspaces are managed in the Claude Console instead. Reporting is what remains: the beta usage and cost analytics endpoints, `GET /v1/organizations/analytics/usage` and `GET /v1/organizations/analytics/cost`, plus the legacy usage report, `GET /v1/organizations/usage_report/messages`. The legacy cost report doesn't exist on this platform.